**Q: What does `cmek_operation_unsupported` mean in the Claude API, and what status code comes with it?**

It is a beta error code returned with HTTP status 400. CMEK stands for customer-managed encryption keys, and the Claude API's Beta reference describes the error this way: "The request is not supported for an organization that uses customer-managed encryption keys."

The error's `details` object has the type `BetaCMEKOperationUnsupportedErrorDetails`:

```
details: BetaCMEKOperationUnsupportedErrorDetails
  error_code: "cmek_operation_unsupported"
```

Take care not to confuse it with `cmek_not_ruled_out`, another 400 error, which applies to an organization that may use customer-managed encryption keys rather than one that uses them.